Every time Rafael starts working with Claude on his university lab's simulation code, he types the same paragraph: which folder holds the solver, which naming style the lab uses, which old module nobody should touch. He keeps that paragraph in a notes app and pastes it in. When he forgets, the suggestions miss the project's conventions.

Claude Code, Anthropic's agentic coding tool that lives in the terminal, offers two ways to give Claude the context it needs. One is a CLAUDE.md file, where project context like Rafael's saved paragraph can go. The other is prompting habits, meaning how he words his requests so they carry the relevant background. Claude Academy's Claude Code page links a guide called "Giving Claude context," on code.claude.com, that covers both CLAUDE.md and prompting habits.